Each morning Dario, a game developer juggling several branches, forgets where he stopped the night before. He wants a single shortcut that gives Claude Code the current state of his repository and the last few commits, without copying terminal output by hand.

Claude Code slash commands can run shell commands and place the output in the prompt, using an exclamation mark followed by the command in backticks. The command-development skill in Anthropic's plugin-dev toolkit shows the pattern for Git:

```markdown
---
description: Show Git status
allowed-tools: Bash(git:*)
---

Current status: !`git status`
Recent commits: !`git log --oneline -5`
```

The `allowed-tools` frontmatter field restricts tool access, and this example sets it to `Bash(git:*)`. The two body lines execute `git status` and `git log --oneline -5` and include what they print, which is the information Dario was copying manually.